Showing users a fragment of a declined answer is a mistake that apps on the Claude Messages API can avoid by ordering their checks. Partial output from a refusal, a response that a safety classifier cut off, gets discarded. In its place goes the explanation carried in `stop_details`, or the app's own wording. The decision depends on one test made before touching the content: whether `stop_reason` equals `refusal`.